The progress-grounding prompt for Claude Fable 5 defines how the model reports on long autonomous runs. Only work backed by evidence gets reported, and anything not yet verified is explicitly labeled as such. The prompt then covers outcomes:

```text
Report outcomes faithfully: if tests fail, say so with the output; if a step was skipped, say that; when something is done and verified, state it plainly without hedging.
```